Some Kubernetes clusters forbid projected tokens inside a sandbox. On the GKE add-on, for example, SandboxClaims are served, yet the admission policy bans all kubelet-issued credentials in a sandbox pod. Claude Managed Agents sandboxes on such a cluster prove their identity with a nonce instead: a new one per sandbox, stored in a Secret, read only by the fetch container via an env valueFrom, and honored only when it arrives from the address of the sandbox's own Running pod. `cma-dispatcher` works this way, creating the Sandbox without a claim, under `-claim-mode direct` (`CMA_DISPATCHER_CLAIM_MODE=direct`).